**Q: I just came across a "gotchas" file in the grant-rfp-writer skill. What is it, and where does it come from?**

The grant-rfp-writer skill is one of the skills in Anthropic's small-business plugin, which lives in the anthropics/knowledge-work-plugins repository on GitHub. Its gotchas reference file is at `small-business/skills/grant-rfp-writer/reference/gotchas.md`. The file lists failure modes in writing grant applications and RFP (request for proposal) responses, described as ones "that waste an evening, lose a winnable bid, or put the organization at legal risk." Each entry explains why the mistake matters and then gives a bad example and a good example. Topics include drafting before the bid decision, inventing past performance, leaving portal registration late and copying text from an earlier proposal.